**Q: I enabled the Bash sandbox in Claude Code, so file edits, web fetches and my MCP servers are all locked down now too, right?**

No, the built-in Bash sandbox works per command and leaves several things outside it. Built-in tools like Read, Edit, and WebFetch execute within the Claude Code process itself and don't spawn arbitrary code. What gates them is your permission rules, written for a path or a domain. MCP servers, command hooks, and plugin monitors are a different case: each is its own process, and they run on the host with no constraint from the Bash sandbox. The sandbox only restricts Bash, PowerShell, and Monitor tool commands and their child processes.